Teaching AI Fluency on Claude Academy has three sections. "Introduction and approaches to teaching AI Fluency" has 3 lessons on scaffolding student AI Fluency through the 4D Framework. "Assessing AI Fluency" has 2 lessons on designing assessments and assignments that develop and measure student AI Fluency alongside disciplinary expertise. "AI's Impact on disciplinary content" has 2 lessons on building institutional capacity for responsible and meaningful AI integration in pedagogy, assessment, and curricula across disciplines.